Claude Science, the beta scientific research tools in Claude, gives a user two ways to check how a result was made. The user can see the code that produced the result, or download the analysis as a Jupyter notebook and explore it in their own tools. For work with a team, users can share an analysis or write up results together. A Pro, Max, Ultra, Team or Enterprise plan is required.